Closing the Console right after registering a Claude Managed Agents webhook endpoint can cost you a value that is displayed only at creation: the 32-byte signing secret, which starts with `whsec_`. Save it first, then make it available to the server process. The Python verification call below (beta SDK, Flask) never mentions the secret:

```python
event = client.beta.webhooks.unwrap(
    request.get_data(as_text=True),
    headers=dict(request.headers),
)
```

It finds the secret in the environment, under the variable name `ANTHROPIC_WEBHOOK_SIGNING_KEY`.